**Server path troubleshooting for `client.rb`**

The server path argument of `client.rb`, the Ruby client in the Model Context Protocol (MCP) tutorial "Build an MCP client", can be checked in three ways when it causes trouble. Confirm that the path to the server script is correct. Switch to the absolute path if a relative one isn't working. Verify the extension: .py for Python, .js for Node.js, or .rb for Ruby.

```bash
# Relative path
bundle exec ruby client.rb ./server/weather.rb

# Absolute path
bundle exec ruby client.rb /Users/username/projects/mcp-server/weather.rb
```